**Thinking of enabling HIPAA readiness on our Claude organization to try it out. I can flip it back off later, yes? And is it instant?**

Neither holds. Enabling HIPAA readiness is permanent for that organization, and an administrator has no ability to disable it, so don't treat it as a trial on an organization you need for general-purpose Claude API access. Use separate organizations if you need both.

As for timing, after you accept the Business Associate Agreement (BAA) in the Claude Console, the HIPAA readiness controls can take as long as an hour to apply.